**A conversation about Claude, AWS and credentials**

*Priya, who maintains a classification service, and Tom, a cloud engineer, talked in mid-May 2026.*

**Priya:** My calls to `claude-3-haiku-20240307` all fail.

**Tom:** Claude Haiku 3 was retired on April 20, 2026, so any request to it returns an error. Anthropic recommended Claude Haiku 4.5.

**Priya:** Can I get Haiku 4.5 through Amazon Bedrock?

**Tom:** Yes. Claude in Amazon Bedrock opened to every Bedrock customer on April 16. Claude Haiku 4.5 and Claude Opus 4.7 became self-serve from the Bedrock console, through the Messages API endpoint `/anthropic/v1/messages`, in 27 AWS regions with global and regional endpoints.

**Priya:** I also want the Message Batches API. Someone mentioned Claude Platform on AWS.

**Tom:** That is a separate offering, launched on May 11. It runs the Claude API on Anthropic-managed infrastructure that you reach through AWS, so billing goes through AWS and you authenticate with IAM. Its native AWS endpoints cover Message Batches, the full Messages API, the Files API, Claude Managed Agents, Agent Skills, code execution and tool use.

**Priya:** Suppose I keep calling the Claude API as I do now. Am I stuck with a static key?

**Tom:** No. Workload Identity Federation launched on May 4. Your workload authenticates with short-lived OIDC tokens from an identity provider we already run, in place of a long-lived API key. AWS IAM is one option, and so are Google Cloud, GitHub Actions, Kubernetes, Microsoft Entra ID, Okta, SPIFFE and more.

**Priya:** How much token handling do I write?

**Tom:** We configure the issuers and federation rules in the Claude Console. The SDK then does the token exchange and the refresh automatically.